A smart greenhouse startup gives its agent a tool that opens irrigation valves. The startup's own backend runs that tool, and the grower wants to confirm each watering from a phone before any water flows. The developer asks where that wait belongs.

In Claude Managed Agents with async tools (beta, header `managed-agents-2026-04-01`), where the agent calls tools from scripts, this is a custom tool. For a custom tool that needs approval, hold the call in your own client until you allow it. The backend receives the call, leaves the valve closed, notifies the grower, and runs the action only after the grower agrees.

The hold covers that one call. The agent, its other scripts and the script's other calls can continue meanwhile. The backend should record the approval from the grower's own response, not from anything that the agent sends.